After a Claude Files API download in C#, the destination of the content picks the read method. Content bound for disk is best taken as a `Stream` and copied into a `FileStream`. Content wanted as a string in code can be read that way instead. Both options sit on the `HttpResponse` from `client.Files.Download` (Anthropic C# SDK 12.41.0 or later, no beta header): `ReadAsStream()` for the first case and `ReadAsString()` for the second.

```csharp
using var response = await client.Files.Download("file_011CNha8iCJcU1wXNR6q4V8w");
await using Stream content = await response.ReadAsStream();
await using FileStream file = File.Create("export.csv");
await content.CopyToAsync(file);
```